Picture a settings screen that lists the Claude models a user can choose from and checks any model ID typed in by hand. Both tasks match a Claude API feature that became available without a beta header on December 17, 2024. The feature also turned a model alias into the canonical model ID behind it. Its name is the Models API.